Two administrators share one Python script for their Claude Console organization. Amara has an Admin API key (`sk-ant-admin01-...`), while Leo signs in with `ant auth login --profile admin --scope org:admin`. They keep editing the same line back and forth.

The Claude Cookbook's Admin API notebook (published August 26, 2026) supports both. It uses an Admin API key when `ANTHROPIC_ADMIN_API_KEY` is set in a `.env` file next to the notebook, and otherwise falls back to the OAuth profile:

```python
import os
import anthropic
from dotenv import load_dotenv

load_dotenv()
ADMIN_KEY = os.getenv("ANTHROPIC_ADMIN_API_KEY")
PROFILE = os.getenv("ANTHROPIC_PROFILE", "admin")

if ADMIN_KEY:
    client = anthropic.Anthropic(api_key=ADMIN_KEY)
else:
    client = anthropic.Anthropic(profile=PROFILE)
```

Amara adds her key to `.env`. Leo sets nothing and gets the `admin` profile, the name he passed to `--profile`. Amara's key doesn't cover service accounts or workload identity federation.